# Decision guide: two results for one async tool call

With async tools in the Claude Messages API, a custom tool's call can be answered first with a running result (`status: "running"`), then with progress updates (later results that are still running), and last with a final result. Claude has to respond between any two results of the same call. When `messages` hold two results for one call with no response from Claude between them, the API returns the 400 error `each tool_use must have a single result`.

Typical causes are two progress updates sent back to back, or a Claude response that you left out of the history because it was empty or because `max_tokens` cut it off.

Locate the pair, then choose by what the older result is:

| Older result | Newer result | Action |
|---|---|---|
| The call's first running result | Final | Replace the pair with the newer result alone. |
| The call's first running result | Running | Remove the newer result, and send its output after Claude's next response. |
| A progress update | Running or final | Merge the pair into one block with both outputs and the newer result's `status`. |
| A final result | Any | Drop the newer result. |

The last row follows from a general rule: once a call has its final result, it accepts no more. The same rule is behind a separate 400 error, `was sent after the call ended`, which is returned when a call had a running result, then a final result, and another result followed. The remedy there is also to drop the result that came after the final one.